Cross-session messaging in Claude Code lets sessions across a user's machines message each other with `SendMessage` and find each other with `ListAgents`. Version 2.1.239 made it available on Windows, matching macOS and Linux. The same version changed `ListAgents` to tell a session its own name, the one that peers use to message it. It also made `ListAgents` and `/list-agents` list live teammates; previously only subagents and other sessions appeared, so a reachable teammate looked absent.